**`client.beta.sessions.events.stream` for the final answer**

`client.beta.sessions.events.stream` opens the event stream of a Managed Agents session as a context manager in the Python SDK's beta namespace. Two event types are enough to capture the final answer: `agent.message` carries the agent's text, and `session.status_idle` is the signal to stop reading. Overwriting a variable on every non-empty message leaves the latest one in it when the loop breaks.

```python
def text_of(content):
    return "".join(b.text for b in content or [] if b.type == "text")

answer = ""
with client.beta.sessions.events.stream(session.id, betas=BETAS) as stream:
    for ev in stream:
        match ev.type:
            case "agent.message":
                if text := text_of(ev.content).strip():
                    answer = text
            case "session.status_idle":
                break
```